To place a tool-use hint in Claude's system prompt, an MCP server needs no explicit capability declaration and no support from the client. No fallback is needed either, because the feature always works. A Python server does it with one keyword argument to `FastMCP`:

```python
mcp = FastMCP("my-server", instructions="Always call search_items before get_item — IDs aren't guessable.")
```

A TypeScript server supplies the same text in the constructor's second argument: `new McpServer({ name: "my-server", version: "1.0.0" }, { instructions: "..." })`. In both languages the setting is called `instructions`, as shown in the server-capabilities reference of the `build-mcp-server` skill.